# Post-incident review: long prompts rejected on Claude Sonnet 4.5

*A fictional incident built on real Claude API dates.*

**What happened.** In early May 2026, a code-analysis service began failing on its largest repositories. Prompts under 200k tokens succeeded and longer ones returned an error. The service called Claude Sonnet 4.5 with the `context-1m-2025-08-07` beta header, which had enabled the 1M token context window.

**Root cause.** Anthropic announced on March 30, 2026 that this beta would retire on April 30, 2026 for Claude Sonnet 4.5 and Claude Sonnet 4. After that date the header would have no effect on those models, and any request beyond the standard 200k-token context window would return an error. The team missed the notice.

**Contributing factor.** An engineer had read the March 13, 2026 news that the 1M window was out of beta and assumed that it covered every model. It applied only to Claude Opus 4.6 and Claude Sonnet 4.6, which accepted requests over 200k tokens automatically, at standard pricing and with no beta header. Claude Sonnet 4.5 and Claude Sonnet 4 stayed in beta that day.

**Fix.** The service moved to Claude Sonnet 4.6, one of the two named migration targets along with Claude Opus 4.6, and stopped sending the header.

**Cleanup found during the review.** Two other assumptions had been out of date since March 13, 2026:

- The client throttled long requests against a separate 1M rate limit. Those dedicated limits had been removed for all supported models, leaving standard account limits in force at every context length.
- The uploader refused more than 100 attachments. The media limit had risen to 600 images or PDF pages per request when using the 1M window.